**Q: I'm new to this tool. What did CRED's developers actually do with Claude Code day to day?**

Claude Code is Anthropic's command line tool for delegating coding tasks from the terminal. Anthropic's customer story on CRED, the Indian fintech company, describes three uses. First, developers relied on it across the end-to-end development lifecycle, from identifying incremental solutions to writing, testing and committing code, in both new and existing projects. Second, it broke complex problems into manageable steps while maintaining structured context management through features like Claude.md. Third, it generated clear, structured documentation for existing codebases, which made those repositories easier to understand and maintain across teams.